**Two billing paths, one account**

A Claude API request can be billed to a linked customer's Claude organization in two ways under the Linked billing beta. In the first, the back end authenticates with a service account's credential and identifies the customer by naming their user profile. In the second, the request uses the OAuth access token of a customer, which is unable to bill anyone else. Both paths lead to the same identity, the OAuth app's operator service account, because a customer's token counts as that account.